**We have several environments, and I need to audit worker keys after restoring our self-hosted Claude Managed Agents database. Can one call cover them all?**

The listing command takes one environment at a time, so run it once per ID. Get the IDs from `ant beta:environments list`. Then, from the top directory of the old release's archive, pass each one as `-env`:

```bash
echo "$ANTHROPIC_API_KEY" | ./cma-server-admin list-keys \
  -base-url http://127.0.0.1:8400 -env env_01595EKxaaTTGwwY3kyXdtbs \
  -key-file - -all
```

Replace the sample `env_` value with your own. Don't skip any environment, because the restore reverted all environment keys: those revoked after the backup work again, and those created after it are gone.